**Q: A colleague's Messages API request has `20251013` next to the `pptx` Agent Skill. Is that a build number, and why would anyone hardcode it?**

A: That string has the form of a version of a pre-built Skill, meaning one that Anthropic manages on the Claude API. These Skills are versioned by date, in a format such as `20251013`. Anthropic releases new versions as it makes updates, so a request that sets `"version": "latest"`, or omits `version`, uses whichever release is newest. Your colleague specified an exact version for stability, which keeps later updates from changing the deployed behavior.

Put the date in the `version` field of the Skill's entry in `container`, and keep it in quotes. A version is always a string, even when it looks numeric. Custom Skills that you upload use a different scheme, with generated `skver_...` IDs.